**Q: Rebuilding images gets old fast. Is there anything in the riv2025-long-horizon-coding-agent-demo that I can change without a Docker rebuild or a CDK deploy?**

Two kinds of change in Anthropic's archived riv2025-long-horizon-coding-agent-demo need neither. The first is a change to the environment variable defaults in the `Makefile`, which you apply to the runtime with:

```bash
make update-runtime-env
```

The repository's CLAUDE.md warns that this target replaces all environment variables, so one added to `launch` but left out of `update-runtime-env` gets wiped on the next update.

The second is a change in `.github/workflows/`. GitHub Actions picks those files up from the `main` branch. The repository was built for AWS re:Invent 2025 and is no longer maintained.